Nothing from an earlier turn drops out of a standard Claude API conversation: each user message and each assistant response stays whole and becomes input for the turns after it. Turn 2 takes in the first exchange and a new message, turn 3 takes in both exchanges and another message, and eventually the context window limit cuts a response short. A chat interface like claude.ai can also use rolling "first in, first out" management. The standard API pattern is called progressive token accumulation.